The prompt of a Claude Code cloud scheduled task is the text Claude runs each time the task fires, and it is the most important part of the task. Since the task runs autonomously, the prompt must be self-contained. It also has to be explicit about what to do and about what success looks like. You write it at creation time, along with a descriptive name. Cloud scheduled tasks, formerly routines, are in research preview in Claude Code.